Gateway sign-in changes when Claude Code gets its policy: the policy loads before the session starts. That matters for `managedMcpServers`, the managed setting (v2.1.259 or later) that provides remote MCP servers to every user. Delivered through server-managed settings, the key is withheld on a machine with cached settings until the server confirms them, and a `claude -p` run on a first launch can finish without the servers. Under gateway sign-in, neither case delays or skips the provided servers.